An infrastructure engineer at a research lab has spent years tuning her `~/.ssh/config`: jump hosts, certificate host keys, Kerberos sign-in. She wants Claude Desktop to open remote sessions on the lab's servers without rebuilding any of that.

She doesn't have to. For SSH remote sessions, Claude Desktop applies the host's entry in the user's `~/.ssh/config`. When the device's OpenSSH client makes the connection, which is the default on macOS and Linux, `ssh` reads that entry itself. Settings such as `ProxyJump`, certificate host keys and GSSAPI (Kerberos) authentication therefore apply. One limit remains: the app still connects only to the resolved hostname that passed `sshHostAllowlist`. To use OpenSSH for every host, an administrator sets `sshTransport` to `system-openssh` (Claude Desktop 1.52386.0 or later).